An online tutoring company is repointing the Helm install that links Claude to its lesson planner, because the first run used the wrong identifier. The installer generated the certificate authority, an administrator has sent a fresh token, and the developer can't remember whether an old one still sits in the cluster.

For a Claude Enterprise MCP tunnel whose CA was created by setup, the setup token from the correct tunnel goes in a Secret named `tunnel-setup`. These commands delete any earlier Secret, with `--ignore-not-found` covering the case where none exists, and then prompt for the token:

```bash
kubectl -n mcp-tunnel delete secret tunnel-setup --ignore-not-found
(
  printf 'Setup token: '; read -rs TOKEN; echo
  [ -n "$TOKEN" ] && printf %s "$TOKEN" |
    kubectl -n mcp-tunnel create secret generic tunnel-setup \
      --from-file=setup-token=/dev/stdin
)
```

Success shows as `secret/tunnel-setup created` from `kubectl`. If the install has a different name, it replaces `mcp-tunnel` in both commands.